**List Effective Spend Limits (Claude API)**

List Effective Spend Limits is a beta Organization endpoint of the Claude API that reports on spending member by member. For each member of the organization it lists two things: the member's effective spend limit and the member's period-to-date spend. It is a `GET` request on the `effective` path beneath `spend_limits`.

```
GET /v1/organizations/spend_limits/effective
```